Help desk tickets pile up the day after a rollout. Employees report that Claude can discuss the email on their screen but cannot find older messages, sort the inbox, or see when colleagues are free.

The pattern points to missing Microsoft Graph consent. Claude for Outlook reads the open email or event through Office.js, but it uses Microsoft Graph for anything that spans the mailbox or calendar. Features that look beyond the open item need consent for Graph and do not work without it. These include search, triage, reading a whole thread, free/busy lookups, and move or flag actions. In an organization, the help desk does not have to solve this person by person, because an administrator can grant Microsoft Graph consent once for everyone. Anthropic's instructions for that step are titled "Grant Microsoft Graph consent".